Agent view in Claude Code: an overview

Agent view is a screen in the Claude Code command-line interface (CLI) for people who keep more than one Claude Code session going at once. Anthropic announced it on May 11, 2026, in a changelog entry labeled Beta, and described the feature as a research preview.

The feature addresses a tracking problem. When several Claude Code sessions run in parallel, it becomes easy to lose sight of which one is still working and which one has stopped to ask a question. Agent view is meant to make running multiple sessions easier without losing track of them. From one screen, a user can run sessions side by side, send them to the background, and see which ones need attention.

At the center of agent view is a single list that contains every session the user has. A session in that list is in one of three conditions: running, waiting on the user, or done. Because all three kinds appear together, a finished session and a session that needs an answer show up in the same place as the ones still in progress.

As a research preview, agent view is offered on five kinds of plans: Pro, Max, Team, Enterprise, and Claude API.